**Decision Guide: Choosing a Structure for a Pitch Deck Slide**

This guide follows the formatting standards of the pitch-deck skill in the Pitch Agent plugin, part of Anthropic's anthropics/financial-services repository. The structures are typical ones, and the template provided decides the specific layout.

**If the slide defines a market,** use label boxes with bullet content and add commentary sections. Pick bullet symbols by meaning: ✓ for items within scope or features present, × for items outside scope or features absent, • for neutral lists and commentary, 1. 2. 3. for process steps or rankings, and ‣ or – for secondary points. Where the template already has symbol conventions, adapt to them.

**If the slide sizes a market (a TAM, or total addressable market, slide),** combine metrics callouts, data tables and key takeaways.

**If the slide analyzes competitors,** use a comparison table or a matrix.

**If the slide summarizes financials,** present charts with supporting data tables.

**Whenever the choice involves a table,** create an actual table object. The standards flag this as critical: text spaced with tabs is not acceptable, because it will never align properly and looks unprofessional. The companion file xml-reference.md holds the XML implementation patterns for tables.

**Whenever a chart is pasted from Excel,** paste the chart only and leave out the data tables that feed it in the workbook. Resize the chart so that it fills its designated area instead of appearing as a tiny thumbnail, keep its aspect ratio so that it is not distorted, and verify that the axis labels, legends and data labels are legible.